A data engineer named Tomás has written several agent definitions for his Claude Code plugin. Some are general helpers and others do one narrow job, and he would like the specialists to live in their own folder.

He can point to that folder with the `agents` field of the plugin's manifest file, `plugin.json`. This field names additional directories or files that hold agent definitions. Its format matches the `commands` field: a single string or an array of strings. When it is left out, the default is `["./agents"]`.

```json
{
  "agents": "./specialized-agents"
}
```

According to the plugin-dev manifest reference, the field suits grouping agents by specialization, keeping general-purpose agents apart from task-specific ones, and loading agents from plugin dependencies. Tomás's split is the second of those cases.